**S&P Global, LSEG, and Daloopa in Claude for M365**

S&P Global, LSEG, and Daloopa are common connectors used with Claude for M365, the add-ins for Excel, PowerPoint, Word, and Outlook. All three provide financial data. A connector links an external tool so that Claude has context beyond the open file or email. Alongside these three, any custom connectors that your organization has enabled are also used, though custom connectors can introduce security risks. This describes direct sign-in with a Claude account; on third-party platforms, connectors are the MCP servers your admin configures.